Issue triage, implementation, code review and verification are the engineering stages named in one Claude Marketplace listing as work that specialized agents can automate. Coordinating such agents across those workflows is what the listing means by building a software factory. This capability is the first item under "What you can do" for Warp, a partner product in the Agentic Infrastructure category.